**An `events/subscribe` request (MCP Events extension)**

`events/subscribe` registers a webhook subscription in SEP-3415, the Model Context Protocol Events extension (created 2026-10-05, Final). Its params hold the event `name`, the `arguments`, a `delivery` object with `mode`, `url` and `secret`, plus `cursor`, `maxAgeMs` and `ttlMs`. The `ttlMs` value is the suggested time to live. Leaving it out selects the server default, and `null` requests no expiry.

```json
{"jsonrpc":"2.0","method":"events/subscribe","id":2,"params":{"name":"incident.created","arguments":{"severity":"P1"},"delivery":{"mode":"webhook","url":"https://proxy.example.com/hooks/client123","secret":"whsec_<base64-of-24-to-64-random-bytes>"},"cursor":null,"maxAgeMs":300000,"ttlMs":3600000}}
```